A designer for a stock-research dashboard sketches two elements for each Claude answer: a one-line status while Claude reasons, and an expandable panel with a recap of that reasoning. The developer hopes that one Messages API request can fill both.

One request cannot supply both. The status line comes from thinking titles, a beta feature that streams short descriptions of what Claude is working on. In each thinking block, titles occupy the place where the summary of the thinking would otherwise be. A request therefore receives titles or summaries, never the two together.

The developer has to choose per request. For the status line, the request is streamed with `thinking.display` set to `"titles"` and the beta header `thinking-display-titles-2026-12-01`. If the reasoning recap matters more on that screen, the request should show a summary of the thinking instead.